**Tier-only tasks in `k12-lesson-differentiation`**

A tier-only task, in the `k12-lesson-differentiation` skill from anthropics/k12-teacher-skills, is work that appears for one proficiency tier, such as the Above extension or an Above-only sub-question. It is written as its own headed block and never as an edit to shared task text. Related rules apply per tier: Below-tier scaffolds follow the skill's rule R4, and the Above-tier extension passes R7's quality test. The asset framing rules in `references/output.md` cover every student-facing block.